**Room to keep going, with work saved**

A genealogy site has hundreds of legacy page templates for Claude to convert. The developer wants each session used fully, but fears a session running out of space while a large batch of edits sits uncommitted.

Anthropic's sample prompt for very long tasks, part of its guidance for current Claude models including Claude 4.6 and later models and Claude Haiku 4.5, addresses both concerns. It suggests a clear plan, invites Claude to spend its whole output context on the job, attaches one caution about significant uncommitted work, and asks for systematic progress until the task is done:

```text
This is a very long task, so it may be beneficial to plan out your work clearly. It's
encouraged to spend your entire output context working on the task - just make sure you
don't run out of context with significant uncommitted work. Continue working
systematically until you have completed this task.
```